**Thumbnails that lose their origin mark**

A recipe site has Claude draw nutrition infographics as PNG files, and its image pipeline then converts them to compressed JPEG thumbnails. An editor asks how to confirm which graphics Claude supplied, and why the thumbnails show no trace of it.

On the Claude API, supported media files from Claude's code execution tool carry a C2PA Content Credential, a signed manifest in the file's metadata, when downloaded through the Files API. Any C2PA-compatible tool can verify it; the open-source c2patool command-line utility is one option.

The credential does not survive every kind of handling. Re-encoding a file removes it, and so do format conversion, screenshots and tools that strip metadata. The site's PNG-to-JPEG step explains the bare thumbnails, so verification should run on the originals as downloaded. For the same reason, a file with no credential may still have been produced with Claude.